A bioinformatician submits design jobs to her institute's Kubernetes cluster, and an hour later none has started. All of them show Pending. The guide to Binder Gauntlet, the binder-design skill in anthropics/life-sciences, lists three likely reasons: no GPU node is free, the GPU pool needs a node selector or toleration, or the cluster names the GPU resource differently.

To learn which applies, she reads the pending pod's Events lines, or asks Claude to describe the pod and read those lines to her. She then corrects the Kubernetes block of `TOOLS.md`, the file that tells Claude how to call each tool. Her platform team can say what a GPU job in that namespace must carry. For other cluster failures, including image pull errors, volume access modes and OOMKilled, the guide points to `cluster/README.md`.